**Q: I'm a non-lawyer using the corporate-legal closing-checklist skill, and no attorney has reviewed whether we're ready to close. What does it give me?**

Instead of a final "ready to close" certification, the skill in Anthropic's claude-for-legal repository provides a brief to bring to an attorney. It covers:

- The full list of conditions precedent with status: done, in progress, not started.
- Anything where evidence of completion is weak or missing.
- Waivers or side letters needed for items that won't close in time.
- Open questions, such as pending counterparty consents and any MAC (material adverse change) or bring-down risk.
- Questions for the attorney: is this ready to call closed, are any conditions being walked past that shouldn't be, and what needs to go on a schedule of exceptions?